**Moving a Managed Agents agent with an advisor to Claude Fable 5.2**

*I changed my Claude Managed Agents agent's model to `claude-fable-5-2`. It also has an advisor configured. Anything else to touch?*

Yes, the advisor has its own `model` setting, and that is a second model name you need to update. Set it to either `claude-fable-5-2` or `claude-mythos-5-2` at the same time you change the agent's model.

The reason is a pairing rule. The executor, meaning the agent's main model, accepts only Claude Fable 5.2 or Claude Mythos 5.2 as its advisor when the executor is Claude Fable 5.2. An advisor left on Claude Fable 5.1 doesn't meet that requirement. Agents without an advisor have no such second name to change.